"Why is this secret passed twice?" a reviewer comments on a pull request at a theater costume rental shop. The code starts the process that answers the shop agent's order lookups.

Both uses belong there. A Python SDK worker for a Claude Managed Agents (beta) self-hosted sandbox reads the environment key from `ANTHROPIC_ENVIRONMENT_KEY`, then gives it to the client as `auth_token` and to `EnvironmentWorker` as `environment_key`:

```python
async def main() -> None:
    environment_key = os.environ["ANTHROPIC_ENVIRONMENT_KEY"]
    environment_id = os.environ["ANTHROPIC_ENVIRONMENT_ID"]
    async with AsyncAnthropic(auth_token=environment_key) as client:
        await EnvironmentWorker(
            client,
            environment_id=environment_id,
            environment_key=environment_key,
            workdir="/workspace",
            tools=lambda env: [*beta_agent_toolset_20260401(env), get_order_status],
        ).run()
```

The worker also takes `environment_id` from `ANTHROPIC_ENVIRONMENT_ID`, a `workdir` that must already exist, and a `tools` factory, here returning the built-in toolset plus the shop's custom tool function `get_order_status`. Awaiting `.run()` starts it. The environment key authorizes posting custom tool results, so no Claude API key appears on this host.